A developer at a travel company runs an itinerary-planning assistant and keeps a spreadsheet that numbers every prompt change by hand, so the team can tell which setup produced which trip plan. A nightly script also resends the configuration, and she worries that it inflates the count.

Claude Managed Agents does this numbering itself. An agent is a stored object holding the model, system prompt, tools, MCP servers and skills. Each update sent to `POST /v1/agents/{id}` that changes the agent creates a new immutable version. Versions are sequential integers that start at 1 and go up by one with each such update.

An update that changes nothing adds no version; the API returns the current one. If the itinerary agent is at version 4, resending identical values leaves it at 4, while a reworded system prompt produces version 5.